**`sessions().resources().update(...)` for token rotation**

`client.beta().sessions().resources().update(...)` modifies a resource on an existing Claude Managed Agents session. Applied to a mounted GitHub repository, this beta Java SDK method rotates the repository's authorization token: the new token is set with `.authorizationToken(...)` on `ResourceUpdateParams`. The variable `repoResourceId` is the repository's resource ID, read from the session's resource list.

```java
var listed = client.beta().sessions().resources().list(session.id());
var repoResourceId = listed.data().get(0).asGitHubRepository().id();

client.beta().sessions().resources().update(repoResourceId, ResourceUpdateParams.builder()
    .sessionId(session.id())
    .authorizationToken("ghp_your_new_github_token")
    .build());
```